**Q: Our org's hooks depend on a couple of environment variables. How do we stop a plugin someone installs in Claude Code from changing them mid-session?**

Set those variables in `env` in your managed settings. Claude Code's built-in sec-default mod, the security default for organizations, treats any variable that managed settings set in `env` as the organization's to decide. A plugin writes the session's own environment with `$.env.set`. When the caller is a person's plugin, meaning one the user installed, which sits in the user tier, sec-default refuses both setting and unsetting such a variable. Listing a variable in managed `env` is therefore how an organization pins the values its hooks rely on.